**Q: Found a bug in the MCPB tooling, and I have a separate question about how MCP itself works. Who do I ask?**

Those go to different places. MCPB is the MCP Bundle format (`.mcpb`) for packaging a local MCP server for Claude Desktop, and help is split three ways:

- Bug reports and feature requests for MCPB belong in the GitHub issues of `modelcontextprotocol/mcpb`: https://github.com/modelcontextprotocol/mcpb/issues
- Questions about the MCP protocol belong in the MCP specification repo, `modelcontextprotocol/modelcontextprotocol`: https://github.com/modelcontextprotocol/modelcontextprotocol
- General Claude Desktop support comes from Claude support: https://support.claude.com/en/articles/9015913-how-to-get-support

File your bug in the first and take your protocol question to the second.